**Worked example: finding HubSpot deals and seeing whether they closed as won**

Suppose a workflow built on the hubspot-api skill, from the hubspot plugin in Anthropic's claude-tag-plugins repository, must find deals of several deal types and show each one's owner and won status.

The first choice is the path. HubSpot object type IDs are interchangeable with names in the URL, and deals are `0-3`, so these two lines are equivalent:

```
POST /crm/v3/objects/deals/search
POST /crm/v3/objects/0-3/search
```

Other types can be swapped the same way. Contacts are `0-1`, companies `0-2`, tickets `0-5`, products `0-7`, line_items `0-8`, quotes `0-14` and leads `0-136`. Calls are `0-48`, emails `0-49`, meetings `0-47`, notes `0-46`, tasks `0-27`, communications `0-18` and feedback_submissions `0-19`.

Next comes the body, `{filterGroups?, sorts?, query?, properties?, limit?, after?}`. An `IN` filter suits a list of deal types. When `IN` or `NOT_IN` targets a string property, its values must be lowercase, or they silently match nothing.

Then the workflow names its properties. A deal's default set is `hs_object_id`, `createdate`, `hs_lastmodifieddate`, `dealname`, `amount`, `closedate`, `pipeline` and `dealstage`. Neither `hubspot_owner_id` nor `hs_is_closed_won` is in it, so both have to be requested. A ticket version of the task would need to ask for `closed_date`, since tickets default to `hs_object_id`, `createdate`, `hs_lastmodifieddate`, `subject`, `content`, `hs_pipeline`, `hs_pipeline_stage` and `hs_ticket_priority`.

Finally, the workflow stays inside the search limits: `limit` no higher than 200, a single `{propertyName, direction}` sort, the 5/6/18 filter caps and the 10,000-result ceiling. Search also carries an eventual-consistency caveat.